**Blocked at the organization level (Team and Enterprise)**

**Blocked**, when an organization on a Claude Team or Enterprise plan applies it, prevents an MCP App from being listed on the Artifacts page. The effect is the same whether the organization blocks the whole connector or only the marked tool, meaning the tool flagged as a global entry point so that people can open the app without asking Claude. This condition is separate from a user's own settings, and Claude shows no error when it leaves the app out.